**The "Unknown tool" result in a Python async tool loop**

"Unknown tool: {name}" is the content that Anthropic's example loop for Claude async tools on the Messages API returns when a call names a tool it does not recognize. The program handles `run_tests`, `list_packages` and `wait`. Every other name reaches the default branch of its Python `match` statement, which answers with a `tool_result` marked `"status": "failed"`:

```python
case _:
    first_results.append(
        {
            "type": "tool_result",
            "tool_use_id": call.id,
            "content": f"Unknown tool: {call.name}",
            "status": "failed",
        }
    )
```

`first_results` collects the answers to the calls in the current response.